# Troubleshooting: no file moves in Claude Code and no error appears

**Applies to:** developers testing uploads or downloads between Claude Code and a tool on a remote MCP server connector. File transfers use an experimental MCP extension, `io.modelcontextprotocol/files`.

**First step.** Open the tool result in Claude Code, which can state why a transfer failed. Your server logs may not help, because your server isn't told when Claude refuses its response. When the result gives no reason, check which requests reached your server and your storage.

If nothing moved and Claude shows no error, recheck the file transfer requirements and each step of your test setup, and then go through these causes.

| Cause | Fix |
| - | - |
| `DISABLE_TELEMETRY`, `DO_NOT_TRACK`, or `CLAUDE_CODE_DISABLE_NONESSENTIAL_TRAFFIC` is set | Unset all of them |
| Claude Code is in print mode (`claude -p`) | Start an interactive session |
| You're signed in to another organization | Run `/status` at the prompt, and sign in with the account that you added the connector to |
| Your server responded to `server/discover` in the last day with an error that stops file transfers | Wait a day, and start a new session |

Any one of the three environment variables keeps Claude Code from transferring files in that session, so clear them together before you start it:

```bash
unset DISABLE_TELEMETRY DO_NOT_TRACK CLAUDE_CODE_DISABLE_NONESSENTIAL_TRAFFIC
```

The `server/discover` cause differs from the others because its remedy is time. The error counts if it happened within the last day, so a retest minutes later can still move no file.